MCP tunnels on Claude Platform, a research preview, have five prerequisites for deployment:

- A deployment target: a Kubernetes cluster, or a VM with Docker and Docker Compose.
- A tunnel.
- A way for your tunnel stack (cloudflared and the proxy) to authenticate to the Tunnels API.
- One or more Model Context Protocol (MCP) servers running in your private network.
- The outbound connectivity that the tunnel components require.